**No need to split the work into steps**

A job that involves a web search, some file reading, running code, and assembling the results can be handed to Claude whole. Claude moves through those stages by itself, and the person asking doesn't have to divide the job up first. This is how a multi-step task runs in the unified Claude experience, which joins chat and Claude Cowork in a single conversation.